**Q: I assume the Prior Authorization Review skill validates all ICD-10 codes in one call but fetches details one code at a time. Correct?**

That's right. In the Intake & Assessment subskill of the Prior Authorization Review skill (anthropics/healthcare repository), Claude is told to send every ICD-10 diagnosis code on the request to the ICD-10 MCP connector in a single batch:

```
icd10_validate(codes=[...])
```

Calling `icd10_validate()` multiple times is listed as a mistake. The details lookup works the other way and is called once for each individual code:

```
icd10_get_details(code="...")
```

That tool accepts a single code only, so passing it an array is also listed as an error. A request with three diagnosis codes therefore needs one validation call and three details calls.